A tutoring startup has spent months refining the instructions that shape its Claude-based writing coach. A university client wants safety data stored in a bucket that the university holds, and the founder asks whether those instructions will land in that bucket and in what form.

With Enterprise Frontier Safeguards (EFS) on Claude Platform, they do land there. The platform's prompts and instructions in that customer's traffic are stored in the customer's bucket as Sealed Safety Data. This data is encrypted, and the university's team can't read it. The protection covers Sealed Safety Data specifically. The same bucket also holds Transcripts, which are readable copies of prompts and responses, and Safety Cases, and the university's team can read both, which show part of the startup's text.